**Quick one: how long does a Claude Managed Agents session transcript stick around, and is the feature ZDR-eligible?**

A transcript persists until you delete it. Sessions in Claude Managed Agents (beta) are stateful resources, so the record of a conversation stays stored after the agent finishes working, and removing it is up to you.

As for ZDR, which stands for zero data retention, Managed Agents sessions are not eligible. There is a single exception: self-hosted Managed Agents under Legacy ZDR. Both parts of that exception matter, since it names the self-hosted setup and the Legacy ZDR arrangement together. Outside of it, treat sessions as not covered by ZDR.